**From a `tool_use` block to a browser result**

*I've got the `tool_use` block in hand. Do I switch on the action name, call `navigate` myself, and assemble the reply?*

No dispatch code is needed. With the beta browser toolset in Anthropic's Python and TypeScript SDKs, hand the block to your driver (your `BetaAbstractBrowserToolset20260801` subclass instance, here `browser`) and collect what it returns.

```python
result = browser.tool_result(call)
results.append(result)
```

```typescript
const result = await browser.toolResult(call);
results.push(result);
```

Note the `await` in TypeScript. The returned block is a ready `tool_result`, and the collected list becomes the content of the next `user` message: `{"role": "user", "content": results}`. Check each result's `is_error`, because later calls in that turn must not run after a failure. A `ToolsetUsageError` isn't caught by this method, so it reaches your loop.